**Two edits that make an existing Go tool callable from code execution**

An application already defines a custom tool for the Claude API and wants code execution to be an allowed caller of it. One edit touches the tool definition: it gains a caller list containing `"code_execution_20260120"`. The other touches the `Tools` slice, which gains an entry holding an empty `anthropic.CodeExecutionTool20260120Param`. The date `20260120` shows up in both. Together they enable programmatic tool calling, which is not a beta feature in the Go SDK.

```go
// new entry in Tools, next to {OfTool: &anthropic.ToolParam{...}}
{OfCodeExecutionTool20260120: &anthropic.CodeExecutionTool20260120Param{}},

// new field on the custom tool's anthropic.ToolParam
AllowedCallers: []string{"code_execution_20260120"},
```